**Q: I'm new to this. Is there a way to run my own code right before or after the agent uses a tool, without wrapping every call by hand?**

Yes, if you use the Claude Agent SDK. Its lifecycle hooks are callbacks that the SDK fires automatically when certain events happen. Anthropic's Agent SDK workshop, built on the Python API, names three of them:

- `PreToolUse`, for when a tool is about to run
- `PostToolUse`, for after a tool is used
- `UserPromptSubmit`, for when the user submits a prompt

On the raw Messages API you would have to intercept those moments manually in your own code. In the Agent SDK the hooks fire on their own, so no manual interception is needed.